Suppose a repository that your agent sessions use contains `ANTHROPIC_WORK_SECRET` or `ANTHROPIC_ENVIRONMENT_KEY`. Either hit marks a self-hosted worker credential. A hit on `sk-ant-`, `ANTHROPIC_API_KEY` or `claude_code/routines` signals an API key or a Claude Code routine token, while `ANTHROPIC_PROFILE`, `fdrl_` and `ANTHROPIC_AUTH_TOKEN` signal Claude API access tokens. Files, agent prompts and deployments get the same search, and vault credentials are inspected for API keys from any Claude organization. This is the credential search that opens a migration out of `limited` sandboxes in Claude Managed Agents (beta).